The built-in GitHub integration at **Organization settings > Connectors** turns off when a Claude Enterprise organization applies the unified HIPAA configuration, a setting for organizations with a Business Associate Agreement. Developers then can't connect a github.com account. Existing connections keep working, however: Claude Code cloud sessions and cloud scheduled tasks can still clone and fetch with an account that a developer connected before the configuration was applied. They can also push to non-public repositories in the organization's linked GitHub accounts if the Claude GitHub App has access to those repositories.